A `tool_result` block is how your application answers a call from the Claude API's computer toolset (`computer_toolset_20260801`). Send one for each call, placed in the next `user` message, and have every one echo this field:

```json
"toolset_name": "computer"
```

Content depends on the member tool that was called. Results for `screenshot` and `zoom` need an image, while the text `OK` is enough for all the others.